A failed sample size calculation does not halt protocol generation in Anthropic's clinical-trial-protocol skill. Claude instead displays a warning with the error message, states that the sample size "requires biostatistician review and validation", and continues with an enrollment target drawn from similar trials identified in the skill's Phase 1. Step 4 of the skill, in the anthropics/life-sciences repository, calls this fallback a pattern-based approach.